**Background and text colors for the Tech Innovation theme in theme-factory?**

Backgrounds are Dark Gray, `#1e1e1e`, and text is White, `#ffffff`. The theme file, `skills/theme-factory/themes/tech-innovation.md` in Anthropic's anthropics/skills GitHub repository, assigns Dark Gray to "Deep backgrounds" and White to "Clean text and contrast".

White text on a dark gray ground fits the theme's description as bold, modern and high-contrast. The remaining two colors in the Tech Innovation palette have other jobs: Electric Blue (`#0066ff`) is the vibrant primary accent, and Neon Cyan (`#00ffff`) is the bright highlight color.